**Q: So, for my health-check ping to Claude I've been building a whole second Python client just to get a shorter timeout. It feels wasteful. Is there a neater trick?**

Chain `with_options()` onto the client you already have. In the Anthropic Python SDK, `client.with_options()` overrides client settings for a single call and does not mutate the client.

```python
client.with_options(timeout=5.0, max_retries=5).messages.create(
    model="claude-opus-5-6",
    max_tokens=1024,
    messages=[{"role": "user", "content": "Hello"}],
)
```

This request to `claude-opus-5-6` runs with a 5-second timeout and up to 5 retries. Later calls made directly on `client` still use its original settings, so nothing has to be reset afterwards and the second client can go.